**Using the Anthropic TypeScript SDK. Do I have to dig through the raw JSON body to see which linked billing error I hit?**

No digging is needed. For Claude Platform OAuth linked billing (beta), catch the error class for the HTTP status, such as `PaymentRequiredError` for a `402`, then read `errorCode` from it.

The default name of that accessor is `error_code`, and these SDKs spell it differently:

| SDK | Accessor |
| --- | --- |
| TypeScript | `errorCode` |
| C# | `ErrorCode` |
| Go | `ErrorCode()` |
| Java | `errorCode()` |
| PHP | `getErrorCode()` |

If you stream, account for `linked_organization_billing_unavailable`, the one code that can also arrive inside a streamed reply. The linked billing `401` and `503` errors have no code to read.